The 55ip MCP, which sits behind the J.P. Morgan Asset Management (55ip) connector in the Claude marketplace, has a stated limit: "The 55ip MCP generates proposals only; it does not create transactions." Its output is a Tax Transition Proposal for moving a client portfolio to a new investment strategy. Advisors use that proposal to evaluate alternatives before deciding how to proceed, and the capability is restricted to existing 55ip clients.